Mei is setting up a Zoom app for a tutoring company. It will read lessons from tutors' calendars and add new ones, and she has to decide which permissions the app asks for. She hopes that one broad calendar permission will cover everything.

The Calendar reference in the Zoom plugin for Claude (repository anthropics/knowledge-work-plugins) advises checking first. It notes that in the Zoom Calendar API, scope names, the names of those permissions, are defined per operation and frequently use granular scope names. Its endpoint tables list methods, paths, summaries and operation IDs, with no scope column. The instruction is: "Check the API Hub operation page for the exact scopes before implementation."

Mei therefore lists the operations she plans to call, such as `Listevent` and `Insertevent`, and looks up each one's page on the Zoom API Hub before she starts building.